The Get Service Account Workspace Member endpoint in the Claude API responds with a `ServiceAccountWorkspaceMember` object. This object is the membership record, and it includes `workspace_role`, the role that the service account holds in the workspace named in the request. Reading that field shows what role the account has there. The endpoint requires an OAuth access token with the `org:admin` scope and does not accept Admin API keys.